**Q: How do I get finished work out of Claude Design? I want to archive copies. Does it export to PowerPoint?**

Claude Design supports export to HTML, PDF, PNG, and ZIP, so you can keep archived copies of generated designs in those formats. Besides file export, there are two other routes out: you can hand a design off to Claude Code, or send it to one of Claude Design's partner tools.

PowerPoint isn't among those four formats. Presentations have their own tool, Claude Slides, which makes on-brand decks from notes, reports, or an existing conversation and exports them to PowerPoint or PDF.